To learn what web search will cost a given agent, Anthropic advises testing the tool on a representative set of the queries that agent is likely to meet in production. Costs depend on the amount of filtering code the model has to write. Anthropic's February 2026 benchmark runs went both ways: price-weighted tokens rose for Claude Opus 4.6, while for Claude Sonnet 4.6 they fell on BrowseComp and on DeepsearchQA. The tool in question is web search with dynamic filtering.